A teacher using a quiz-generation app reports that one statistics worksheet never gets produced. The app's developer sees that Claude declined the request, but the app never saved why, or which model handled it. Rewriting the prompt twice has not helped.

API tracing on Claude Platform covers the first gap. With tracing, a request's span, its entry in the trace, holds the refusal category and the model that served the request. Reading that span tells the developer which category the worksheet fell under and which model responded.

For the second problem there is an escalation path. When a reworded request is still declined, the developer can contact support at https://support.claude.com/en/articles/9015913-how-to-get-support. The message should include the request ID of the declined Claude API call.